A pet-supply shop manager has a short brief and a picture of a dog harness, but no photo of anyone to appear in the video. She asks who will be on screen.

The QuickDesign CLI skill has Claude put that decision to her before any generation. When no avatar or creator image is supplied for a UGC (creator-style) video, Claude calls `AskUserQuestion`, a tool that shows a structured option list, with three choices: upload a creator headshot, pick from the QuickDesign avatar library (5,000+ portraits), or proceed with a creator described in prose, which carries a risk of a synthetic look. For a user who is brief-only, Claude recommends picking from the library. The skill's reason is that Seedance 2.0 R2V, given only a prose description of the person, hallucinates a generic-looking one.